An empty `labels` array is a valid result when the Compliance API reports the Microsoft Purview sensitivity labels on an uploaded file, and so is an array that leaves some labels out. The array never holds more than 16 entries. All of these outcomes come under the same status, so code that reads the beta `purview_sensitivity_labels` object for a Claude Enterprise organization should not assume a first element exists when `type` is `found`.